Controlling what an agent can access and do inside a self-hosted sandbox is the job that NVIDIA OpenShell can take on in Claude Managed Agents. It does this by acting as the sandbox's runtime. Anthropic announced the option, in public beta, on Sep 28, 2026, under the Claude changelog headline "Claude Managed Agents now works with NVIDIA OpenShell". That entry is marked Beta, and the account type that it applies to is API.